A gym owner tells the contractor maintaining her workout-plan generator, "We pay about $800 a month for the Claude API." The contractor has that number, a day of the app's `response.usage` logs, and no usage or cost reports.

At this level of data, each cost lever's savings ceiling is stated as a percentage of the current bill. Dollars appear only as a parenthetical in the form "(~ $Y at your reported $X/mo)". A line in the contractor's report might read: "Caching ceiling: 25% of current bill (~ $200 at your reported $800/mo)."

The percentage is the claim; the dollar amount is just the owner's own arithmetic on the total she reported. The same format applies when only a reported bill total exists. A dollar range labeled `measured` is reserved for ceilings drawn from usage and cost reports, since an estimate must not look like a measurement.